A quickstart name placed after `/claude-api managed-agents-onboard` makes onboarding to Claude Managed Agents, Anthropic's hosted agent service, start from the ready-made template of that name:

```
/claude-api managed-agents-onboard deep-researcher
```

The name cannot be arbitrary. Valid names are the file stems (file names without their extension) in the `claude-api` skill's `shared/managed-agents-quickstarts/` directory.